# Bash sandboxing in Claude Code: purpose and platform requirements

Claude Code lets Claude run shell commands on your machine. Bash sandboxing is the feature that restricts those commands in two ways: it limits the locations they can write to, and it limits the websites and servers they can connect to. It isn't a security boundary, so it shouldn't be relied on as one.

What you install first depends on the operating system.

| Platform | What Bash sandboxing needs |
| - | - |
| macOS | Nothing. It runs with no extra packages. |
| Linux | bubblewrap and socat |
| WSL2 | bubblewrap and socat |
| Windows | Run Claude Code in WSL2, then install bubblewrap and socat there |

The Linux sandbox uses both bubblewrap and socat. On Debian or Ubuntu, one command installs the pair:

```bash
sudo apt-get install bubblewrap socat
```

Restart Claude Code once the installation finishes. Ubuntu users should know about one complication in advance, which is that AppArmor can stop bubblewrap from starting.

Windows users follow the Linux route, because on Windows Bash sandboxing is used by running Claude Code inside WSL2 with the same two packages.

With the prerequisites in place, turning the feature on takes three stages. You first choose one of two sandbox modes, regular permissions or auto-allow. You then enable sandboxing, either for a single project or across projects. Finally, you run two test commands to confirm that the sandbox is working.